After editing a Claude app's system prompt and saving the new eval run as `v2`, a developer wants the `/claude-api build-eval` report to describe that variant in one line and explain the reason for the edit. Both come from one file that every non-baseline variant directory should contain. The description is taken from its first non-heading line. Without the file, the Harness Changes panel lacks a rationale and a shifted metric has no visible cause. Its name is `change.md`.